`ContentBlock.thinking()` and `ContentBlock.text()` in the Claude Java SDK narrow a response block to one variant and return `Optional<T>`. Consume the result with `.ifPresent(...)` or with `.stream().flatMap(...)`. A second style uses pairs such as `isThinking()` and `asThinking()`: the first returns a boolean, and the second unwraps the block but throws if it is a different variant.

```java
response.content().stream()
    .flatMap(block -> block.text().stream())
    .forEach(textBlock -> System.out.println(textBlock.text()));
```